The `model` attribute of `anthropic_beta_bedrock_agent`, a data source in the Anthropic Terraform provider, describes the model used by a Managed Agents agent on Amazon Bedrock. It holds `id` (the model that powers the agent), `effort`, `inference_geo` and `speed`. `model.effort` says how hard Claude works on each inference call and is one of `low`, `medium`, `high`, `xhigh` or `max`. It is always present, because it is resolved to the per-model default at save time when not supplied.

```hcl
data "anthropic_beta_bedrock_agent" "example" {
  agent_id = "<agent ID>"
}

output "model_id" {
  value = data.anthropic_beta_bedrock_agent.example.model.id
}
```